**Giving Claude access to your own retail purchase history**

A shopper who wants to ask Claude about what they bought at Walmart, Target, Amazon or other retailers, and to choose which brands receive those purchases, can do both through one plugin in the Claude marketplace. The purchase history comes from retail accounts that the shopper links through Subtotal, and it is the shopper's own. The plugin that provides this connection is called Subtotal: For Shoppers.